A consultant who sets up the same coding agent for several clients is tired of hand-adding permission to read the container image in every new AWS account.

The repetition comes from the CDK stack (the infrastructure code) of Anthropic's archived riv2025-long-horizon-coding-agent-demo. It does not give the AgentCore execution role read permissions for ECR, where the Docker image is pushed, so every new deployment needs a manual inline policy. LEARNINGS.md lists the fix as still needed in `infrastructure/lib/claude-code-stack.ts`, alongside the other generated policies:

```typescript
// Within the agentCoreRoleName block:
new iam.Policy(this, 'AgentCoreECRPolicy', {
  statements: [new iam.PolicyStatement({
    effect: iam.Effect.ALLOW,
    actions: [
      'ecr:GetAuthorizationToken',
      'ecr:BatchGetImage',
      'ecr:GetDownloadUrlForLayer',
    ],
    resources: ['*'],
  })],
  roles: [agentCoreRole],
});
```

The README advises anyone adapting the code to review its IAM policies against their own threat model before deploying to an account that holds real workloads or data.